Tool allow-listing, in Anthropic's Zero Trust for AI Agents guide, restricts agents to approved tools. An organization maintains explicit lists of permitted tools for each agent function and, following deny-by-default, rejects any invocation of a tool that is not listed. The guide wants the control enforced on two fronts: directly at the agent level with allow/deny permissions, and outside the agent level in case the agent or its environment is compromised.